# Buttons and ghost text: two paths into the prompt box in next-steps

The next-steps plugin from anthropics/claude-plugins-community presents its suggested prompts in two ways, and each relies on a different call.

| | Buttons | Ghost text |
| --- | --- | --- |
| Which suggestions | All of them, up to three | The top one only |
| Location | Above the input box | Inside the prompt box, dimmed |
| How to accept | Press `1`, `2` or `3` from an empty box, or click | Press Tab |
| Call involved | `$.prompt.fill` on a press | `$.prompt.suggest` |

**Buttons.** The plugin draws these through the `ui.render` hook on `AbovePrompt`. A number key selects one from an empty prompt box, and a click does the same job. The press triggers `$.prompt.fill`, which writes the suggestion into the box as a draft. The user then edits the draft and presses Enter to send it.

**Ghost text.** This is the dim text displayed in the prompt box itself. The plugin passes its top suggestion to `$.prompt.suggest`, and Tab accepts it. The first suggestion can therefore be reached by `1`, by a click or by Tab, while the second and third are reached by their number or a click.

**Clearing the suggestions.** There are two ways for them to go away. The user can press `0` to dismiss them, and the plugin hides them itself on the `turn.start` hook when a new turn begins.